An MCP server can change its tools two minutes after telling a client that the list may be reused for five, and doing so is allowed: servers MAY alter the data while the time-to-live is still running. The 2026-07-28 Model Context Protocol specification frames the duration as a reasonable period for avoiding another fetch, not as a period during which the content is locked. For that reason it describes the `ttlMs` field as a hint about freshness.